Keeping a rounded number faithful to the original is the first concern: the figure should not change materially, and small values therefore need finer steps. Similar figures should then be treated alike, since consistency outranks precision. When a range is created, the low end goes down and the high end goes up. A mean or median carries the same precision as the data behind it. Anthropic sets out these four rounding principles in the "Calculation Verification Reference" of the pitch-deck skill, within the Pitch Agent plugin in anthropics/financial-services.